The go/no-go reference is a file in the grant-rfp-writer skill of Anthropic's Small Business plugin, kept in the GitHub repository anthropics/knowledge-work-plugins. It covers the decision on whether to bid at all, and it sets out five checks to run before anyone writes a word of a grant or RFP response. The checks are eligibility, mandatory qualifications, compliance mechanics, capacity to deliver, and fit and odds. They appear in that order because they are ranked by how fast each one kills a bid.